To download a Message Batch's `.jsonl` results using AWS credentials, gather the AWS region, access key ID, secret access key, session token, workspace ID and batch ID, then run:

```bash
curl https://aws-external-anthropic.$AWS_REGION.api.aws/v1/messages/batches/$MESSAGE_BATCH_ID/results \
    -H 'anthropic-version: 2026-10-21' \
    --aws-sigv4 "aws:amz:$AWS_REGION:aws-external-anthropic" \
    --user "$AWS_ACCESS_KEY_ID:$AWS_SECRET_ACCESS_KEY" \
    -H "x-amz-security-token: $AWS_SESSION_TOKEN" \
    -H "anthropic-workspace-id: $ANTHROPIC_AWS_WORKSPACE_ID"
```

AWS SigV4 signing authenticates the call, and no bearer `Authorization` header is written in the command. The region appears in both the hostname and the signing string. This is the form that Retrieve Message Batch results takes on Claude Platform on AWS.